`auto_raise` is a read-only attribute of the `anthropic_beta_spend_limit` resource in the Anthropic Terraform provider. It describes the automatic raise on the spend limit, or is `null` if the limit has none. Only a Claude Enterprise member's per-user limit can have such a raise. The raise is set when the member's spend-limit increase request is approved automatically, and Anthropic reverts the limit some time after the raise's `expires_at` datetime.